**Some customers use our app, but others just buy Claude API access through us, and one resells Claude downstream. Same EFS profile setup for everyone on Bedrock?**

Those last two kinds need adjustments to their user profile, the record that identifies an end customer to Anthropic under Enterprise Frontier Safeguards (EFS) on Amazon Bedrock.

For an end customer who buys API access from your platform, set the profile's access type to `passthrough`.

For an end customer who serves Claude to their own customers, use two user profiles. EFS applies only to that company's internal use, not to the traffic it serves to its customers, so one profile isn't enough. Sort out which kind each end customer is before you start onboarding them.